**Upgrade note: what changes in refusal costs when you change Claude models or hosts**

Teams that move to another Claude model, or to another hosting platform, often ask which of their refusal cost assumptions need revisiting. A refusal is a declined request, and fallback is the retry of that request on a different model.

*Confirm that the model is covered.* Refusals and fallback pricing lists these model IDs as supported:

| Family | Model IDs |
| --- | --- |
| Haiku | `claude-haiku-5-5` |
| Sonnet | `claude-sonnet-5-5`, `claude-sonnet-5-6` |
| Opus | `claude-opus-5`, `claude-opus-5-5`, `claude-opus-5-6` |
| Mythos | `claude-mythos-5`, `claude-mythos-5-1`, `claude-mythos-5-2` |
| Fable | `claude-fable-5`, `claude-fable-5-1`, `claude-fable-5-2` |

*Changing hosts leaves the rules alone.* The question of which refusals are billed has one answer on every platform. The pricing has stable status on Microsoft Foundry, Amazon Bedrock, Amazon Bedrock (bedrock-runtime), Claude Platform on AWS, Claude Models on Google Cloud (Anthropic managed), Claude Models on Google Cloud (Google managed), and the Claude API.

*Changing models means updating the rates.* No flat refusal fee or fallback fee exists to carry over. A billed refusal is priced like any other request on the model that ran it, so moving the primary model from `claude-sonnet-5-5` to `claude-opus-5-5` means pricing billed refusals at the Claude Opus 5.5 rates. The retry is its own charge at the fallback model's rates, added to whatever the refusal cost, so replacing the fallback model means updating that second line as well.